When video fails to appear in a browser app built on the Zoom Video SDK for Web, there are two things to do: display the video with `attachVideo()`, and check the events that the SDK emits. That recommendation comes from the video-sdk/web skill in the partner-built Zoom plugin for Claude (anthropics/knowledge-work-plugins repository). The skill describes the SDK as event-driven and says an app must listen for events to render participant videos, naming `peer-video-state-change`, `user-added` and `user-removed` as the key ones.